Suppose an agent's memory store should be rebuilt from two earlier sessions, with attention on coding-style preferences. In Claude Managed Agents this is a dream (research preview, Claude API). From Python, the store's ID goes in `memory_store_id`, the two session IDs go in `session_ids`, and the focus is stated in `instructions`, which may be left out. The method that accepts all of this is `client.beta.dreams.create`, shown with `claude-opus-5-6` as the pipeline's model:

```python
dream = client.beta.dreams.create(
    inputs=[
        {"type": "memory_store", "memory_store_id": store_id},
        {"type": "sessions", "session_ids": [session_a, session_b]},
    ],
    model="claude-opus-5-6",
    instructions="Focus on coding-style preferences; ignore one-off debugging notes.",
)
```